Running a Claude Enterprise MCP tunnel on Docker Compose with an incorrect stored domain or ID? Work from the install's deployment directory, which is where the correction commands run unless a step names another place. The edit itself goes on the first host and stays undeployed for now: in its `.env`, the domain is `TUNNEL_DOMAIN` and the ID is `TUNNEL_ID`. These steps cover research preview tunnels only on release 3.0.0 or later.